# Troubleshooting: missing fields and records in the Claude API compliance activity feed

These entries cover data that seems to be missing from `GET /v1/compliance/activities` but is absent by design.

**An OAuth app lost its connection, but no revocation appears.** The `platform_oauth_connection_revoked` activity marks the withdrawal of consent given to an OAuth app, after which the app gets no new tokens through that connection. It identifies the app by `oauth_client_id` and the connection by the tagged `oauth_connection_id`. Only some revocations produce a record. If the app, or the organization that registered it, did the revoking, any record exists only in that organization.

**The revocation record has no `reason`.** Look at `actor` first, because a direct revocation by a person omits the reason and names the person there. The field is also left out when the app revoked the connection itself, when a system actor did so for an unlisted reason, and on older records. Searching for `unspecified` finds nothing, since the value is in the schema but never written. An unrecognized value is not an error, because new reasons may be added.

**A `platform_organization_created` record lacks `created_organization_uuid`.** This optional field holds the UUID of the new Claude Console organization, and events recorded before the field existed do not set it. The older `created_organization_id` (such as "org_01HX...") is deprecated in favor of the UUID.

**A `platform_prepaid_credits_purchased` record has no `bundle_id`.** That field names a predefined credit bundle, and it applies when a bundle was bought rather than a custom amount. Both it and `purchase_id`, the paid purchase (such as "cpur_01HX..."), are optional and may be null.